**When a Plugin version's content scan has not finished**

A request to the Claude API's Plugins resource can be turned away with HTTP status 409 because a version's content scan is still in progress. The caller should try again after the scan has finished. The string `plugin_version_id`, inside a `ScanPendingErrorDetails` object, tells which version is being scanned. Status 409 is also used for `plugin_name_taken`, so the code is what distinguishes this case:

```
error_code: "scan_pending"
```